Raising `MaxTokens` on a non-streaming `client.Messages.New()` call can stop the Anthropic Go SDK from sending the request at all. That field is the basis for the SDK's estimate of the request's possible duration, and an estimate above 10 minutes means the Claude API never receives the call. What the program gets back is an error that reads `streaming is required for operations that may take longer than 10 minutes`.